The cowork-plugin-customizer skill from Anthropic's knowledge-work-plugins repository controls when the user sees MCP results. During Phase 4, where Claude searches for and connects MCPs for the tools identified in customization, the skill says not to present MCPs one at a time. Claude is told to collect all of the results and show them together in the summary output that follows customization.